**Deleting a memory store from the command line (Amazon Bedrock)**

To erase a memory store from a terminal, set five variables first: `AWS_REGION`, `MEMORY_STORE_ID` (a `memstore_...` ID), `AWS_ACCESS_KEY_ID`, `AWS_SECRET_ACCESS_KEY` and `AWS_SESSION_TOKEN`. Confirm the ID, since the action is irreversible, and then run:

```bash
curl https://bedrock.$AWS_REGION.amazonaws.com/anthropic/v1/memory_stores/$MEMORY_STORE_ID \
    -X DELETE \
    -H 'anthropic-version: 2026-10-21' \
    -H 'anthropic-beta: managed-agents-2026-04-01' \
    --aws-sigv4 "aws:amz:$AWS_REGION:bedrock" \
    --user "$AWS_ACCESS_KEY_ID:$AWS_SECRET_ACCESS_KEY" \
    -H "x-amz-security-token: $AWS_SESSION_TOKEN"
```

This command invokes the beta Delete a Memory Store endpoint that the Claude API offers on Amazon Bedrock.